**A different history list although nothing was deleted**

Users may see another set of conversations in the history list while the underlying store on the device is untouched. That happens when the connection mode changes, which counts as a change of identity. In Claude for M365, the trigger is replacing the standard manifest with the custom third-party manifest, or replacing the third-party one with the standard one.